**The canned reports are fine, but I need to dig into why our pipeline got smaller. Does Windsor.ai for CRM have anything for that kind of deeper investigation?**

The crm-analyst agent in the Windsor.ai for CRM plugin for Claude is meant for this. It is a CRM analyst for Windsor.ai, intended for multi-step work, and diagnosing why the pipeline shrank is one of the named examples of its use. The agent works across HubSpot, Salesforce, Pipedrive, GoHighLevel, Zoho CRM and ActiveCampaign. It is the plugin's only agent and sits alongside seven skills and four slash commands, such as /pipeline-report.